# Reply to a team that creates its agents in Java and C#

You asked what your provisioning services must do to put our internal MCP server's tools on a Claude Managed Agents agent (beta) as custom tools.

The job has two halves. Your half declares the tools on the agent, authenticates with the Claude API key (`ANTHROPIC_API_KEY`), and belongs wherever agents get created rather than on the worker host. In the other half, the self-hosted sandbox worker authenticates with the environment key, connects to the same MCP server and serves the tools. That half uses `EnvironmentWorker`, which the Java and C# SDKs lack.

For Java, add `com.anthropic:anthropic-java-mcp` and send MCP server credentials with `.customizeRequest()`. For C#, run `dotnet add package ModelContextProtocol` and use `AdditionalHeaders`. Should other teams ask: PHP uses `composer require mcp/sdk` with `headers`, Ruby uses `bundle add mcp faraday event_stream_parser` with `headers`, and Rust uses `cargo add rmcp --features client,transport-streamable-http-client-reqwest` with `.custom_headers()`.

Each MCP tool yields one `custom` entry, built directly from its `name`, `description` and `inputSchema`. The Python version, typed as `BetaManagedAgentsCustomToolParams`, shows the shape to reproduce:

```python
{
    "type": "custom",
    "name": tool.name,
    "description": tool.description or tool.name,
    "input_schema": cast(Any, tool.inputSchema),
}
```

The `or` substitutes the name when a description is missing. The `cast` only satisfies the SDK's typed parameter and leaves the schema as it was.

That shape omits a permission policy, and the omission matters. A wrapped tool falls under the custom tool default of `always_allow`, not the MCP toolset's `always_ask`. Give every tool a policy: the field is `permissionPolicy` in Java and PHP, `PermissionPolicy` in C# and Go, and `permission_policy` in Python.